New to a trial's data team, a data manager spends his days on hands-on checks that confirm work met the required standard. He wants to know what this activity is called and where it sits in the larger scheme. The protocol template in Anthropic's clinical-trial-protocol skill (anthropics/healthcare repository) cites ICH E6 Section 1.47, from the International Conference on Harmonisation's Good Clinical Practice (GCP) guidance, for the definition of quality control (QC): "The operational techniques and activities undertaken within the quality assurance system to verify that the requirements for quality of the trial-related activities have been fulfilled." His checks are QC because they verify that requirements were met. They take place inside quality assurance, which Section 1.46 defines as the planned and systematic actions established to ensure compliance with ICH GCP and applicable regulatory requirements.